"Hello everyone! Bot has joined the meeting." is the greeting that the Zoom plugin's full Windows Meeting SDK chat example (anthropics/knowledge-work-plugins) sends to all participants, right after initializing the chat controller. Neither step happens until the app is actually in the meeting. The example waits for the status `MEETING_STATUS_INMEETING`, which it checks inside the meeting status callback `onMeetingStatusChanged(MeetingStatus status, int iResult)`.

```cpp
void onInMeeting(IMeetingService* meetingService) {
    // Initialize chat when in meeting
    initializeChat(meetingService);

    // Send a greeting
    sendMessageToAll(L"Hello everyone! Bot has joined the meeting.");
}

// inside onMeetingStatusChanged
if (status == MEETING_STATUS_INMEETING) {
    onInMeeting(g_meetingService);
}
```